**Putting a deployment on hold and bringing it back**

Suspending a Claude Managed Agents (beta) deployment and later resuming it takes a matched pair of SDK calls in Python or TypeScript. The same resource also creates a deployment, updates it, archives it and runs it. Looking at runs happens elsewhere, on the separate `deployment_runs` resource, which TypeScript spells `deploymentRuns`. The resource holding the six management methods is `client.beta.deployments`.

```python
# Python
client.beta.deployments.pause
client.beta.deployments.unpause
client.beta.deployment_runs.list  # separate resource
```